Before wrapping Claude API calls in a hand-written retry loop, check what the client library already does. Rate-limit responses (429) and server-side failures (5xx) are retried automatically by the Anthropic SDKs with exponential backoff, twice by default. One 429 stays unresolved however many attempts are made: the one returned at the usage tier's monthly spend cap, until access resumes. The setting behind the attempt count is `max_retries`, and its default value is 2.